An independent bookstore network is writing an internal wiki entry on keeping Claude's link to its inventory server alive. A draft borrowed from a partner company lists tasks that don't match this deployment.

The mismatch comes from the certificate option. A Claude Enterprise MCP tunnel uses one of three, and each treats the server certificate and the certificate authority (CA) differently:

| Option | Server certificate | CA |
| --- | --- | --- |
| Setup token | Date in your install; check that renewal runs | Date on the tunnel's page; replace the CA that setup created |
| Your own CA | Date in your install; check that renewal runs | Date on the tunnel's page; replace it more than 90 days early |
| Your own server certificate | Date set by you; renew it | Date set by you; replace it |

One paragraph can be copied unchanged. Under every option, the connect token's date is on the tunnel's page, and you replace the token before then.